**Call cap with a last-call message**

A call cap is a limit, enforced by application code, on how many calls one task may make in an agent loop built on the Claude API. It is a crude stop meant for a loop that never finishes, and the model cannot see it. Pair it with a last-call message: on the turn before the cap, tell the model that its next call is its last. The model can then answer instead of being cut off.